A nonprofit's treasurer receives a quarterly pack in which a large overspend is explained as "timing" and another as "various small items." She can tell that she has learned nothing, and she wants to say precisely what is missing.

The variance-analysis skill in Anthropic's finance plugin lists the anti-patterns, or bad habits, to avoid when explaining variances. Circular wording is one: "Revenue was higher than budget due to higher revenue" explains nothing. Vague wording is another: "Expenses were elevated this period" leaves open which expenses and why. "Timing" is not enough unless it says what was early or late and when it will normalize, and "one-time" needs the item itself explained. For a material variance, "various small items" must be decomposed further. The last mistake is focusing only on the largest driver while ignoring offsetting items.

The treasurer can therefore ask what moved, when it will normalize, and what the small items were.